**Hello! I maintain a set of brand-writing rules as a Skill and want my Messages API app to use it. Where does it get registered, and what environment will it end up running in?**

Register it with the Skills API, which is the group of `/v1/skills` endpoints for creating and uploading your own Agent Skills for the Claude API. After the upload, you list the Skill's `type` and `skill_id` in `container.skills`, exactly as you would for a pre-built Skill such as `docx`.

At run time it lives in the container of the code execution tool, so that tool must be part of the request. The container is sandboxed: it has no network access, and packages cannot be installed while the Skill runs. Check any bundled scripts against those two limits before you upload.